**Q: I've never seen Hebbia's Matrix in action. If I type a request in ordinary English, what happens next, and where does Claude come in?**

Your request is first handled by Hebbia's meta-prompting, which turns plain-language requests into prompts for the model. Claude then runs each step of the analysis across hundreds of documents. The material a banker or investor works through can include a company's public filings, its credit agreements, internal documents and structured data such as CRM information. Every answer lands in its own cell on a grid in Matrix, Hebbia's product for financial professionals. According to the July 2026 claude.com profile of Hebbia, that layout gives full transparency, traceability and steerability.